**`ANTHROPIC_OPEN_TELEMETRY*` environment variables**

`ANTHROPIC_OPEN_TELEMETRY*` variables set some of the Anthropic SDK's OpenTelemetry options from outside your code. The options as a group decide what goes into spans and where spans are sent. Four of them have a variable:

- `traces.content_mode`: `ANTHROPIC_OPEN_TELEMETRY_TRACES_CONTENT_MODE`
- `traces.max_content_bytes`: `ANTHROPIC_OPEN_TELEMETRY_TRACES_MAX_CONTENT_BYTES`
- `propagation` (every SDK except C#): `ANTHROPIC_OPEN_TELEMETRY_PROPAGATION`
- `open_telemetry`, the on/off switch: `ANTHROPIC_OPEN_TELEMETRY`

No variable is listed for `conversation_id` or `tracer_provider`, so set those in code. Passing `open_telemetry` to the client overrides these variables as a whole.